While improving a spreadsheet-formula helper, the automated loop proposes a fix in a file that belongs to the eval's own machinery, not in the prompt. The developer had expected the rounds to run back to back without supervision and wants to know whether this one will too.

It will not, if that file is on a particular list. Eval hill-climbing (`/claude-api hillclimb`) changes a Claude-powered app and re-runs a fixed eval each round, and its state file `_state.json` has a `harness_paths` field. When a round's patch touches a path listed in `_state.json.harness_paths`, the next run stops for `--approve-harness`.

Such a round should not be started unattended. The user is shown the diff, and the loop waits for an OK before running. For the formula helper, the developer reads the proposed edit to that file and approves it before the eval goes ahead.